Fixture isolation is a property to confirm in every grader that the gates of an eval depend on. The fixture is the controlled setup for a case, and nothing outside it, such as host repo state, pre-seeded files or the wall clock, may be able to flip the verdict. The grader must also read the artifact that the agent actually writes. Before round 1 of `/claude-api hillclimb` on a Claude-powered app, a grader failing either test is known not to be measuring the agent.